**Limiting which addresses the MCP Tunnels gateway can reach**

Out of the box, the MCP Gateway in MCP Tunnels (private beta) may connect to upstreams in the RFC 1918 private ranges. An upstream that resolves outside the permitted ranges produces "IP validation failed" in the gateway logs. If the address is legitimate, the fix is to add the right CIDR range to the list in `upstream.allowed_ips`:

```yaml
upstream:
  allowed_ips:
    - 10.0.0.0/8
```

A separate switch removes the check altogether, even though that check helps prevent request forgery attacks. It is named `upstream.disable_ip_validation` and is `false` unless changed.